**`FORCE_PROMPT_CACHING_5M` in Claude Code**

`FORCE_PROMPT_CACHING_5M` set to `1` makes Claude Code use the 5-minute prompt cache TTL (time to live) even where the 1-hour TTL would otherwise apply. It overrides five other controls. Three are environment variables: `CLAUDE_CODE_PROMPT_CACHE_TTL`, `CLAUDE_CODE_SUBAGENT_PROMPT_CACHE_TTL` and `ENABLE_PROMPT_CACHING_1H`. Two are settings: `promptCacheTtl` and `subagentPromptCacheTtl`.

```bash
export FORCE_PROMPT_CACHING_5M=1
claude
```